Exit status `1` right after Anthropic switches the beta Access Transparency log to a new signing key is the outcome to expect from a verification tool release that does not carry that key. The tool cannot pick the key up at run time, since its keys are built into the release and none are fetched from the API. To clear the failure, run the matching release of `axt-verify`.